Two product lines at a game studio, level generation and localization, each have their own environment for running agent tools on studio hardware. A developer hopes that one token can serve both workers.

It can't. In Claude Managed Agents, the credential that a self-hosted worker uses to reach its jobs is `ANTHROPIC_ENVIRONMENT_KEY`, and its scope is the work queue of one environment. The studio needs a key for each.

To get one, open the environment's page in the Console and choose "Generate environment key". The value looks like `sk-ant-oat01-...`. Supply it to that environment's worker as `ANTHROPIC_ENVIRONMENT_KEY`, keep it in a secrets manager, and rotate it if it is exposed.

Console-generated environment keys don't work on Claude Platform on AWS or on Claude Models on Google Cloud (Anthropic managed), where workers authenticate with those clouds' credentials.